To find out whether a Claude model works with SDK-driven retries of refused requests, compare its ID with this set: `claude-haiku-5-5`, `claude-sonnet-5-5`, `claude-sonnet-5-6`, `claude-opus-5`, `claude-opus-5-5`, `claude-opus-5-6`, `claude-mythos-5`, `claude-fable-5`, `claude-mythos-5-1`, `claude-fable-5-1`, `claude-mythos-5-2`, and `claude-fable-5-2`. These twelve are the supported models for client-side fallback, a Claude Platform feature in beta, in which an SDK middleware sends a refused request again to the fallback models that the developer has listed.